**Different Bedrock permissions for different teams**

Hassan administers devices at a manufacturer. Engineers and the sales team should have different Amazon Bedrock permissions, and he is looking for a way to assign roles by group inside one configuration.

With in-app AWS sign-in in Claude Desktop on 3P (third-party), where users sign in through IAM Identity Center inside the app, each deployment has one AWS account and one role. Every user in a given managed configuration signs in to the same account and assumes the same permission set.

To separate the groups, Hassan deploys distinct configuration profiles, one to the engineers and one to sales, each with its own `inferenceBedrockSsoRoleName` value. Both profiles need all four `inferenceBedrockSso*` keys, because a partial set does not enable in-app sign-in.